**Can someone outline the move to Agent Sandbox `v1beta1` for self-hosted Claude Managed Agents on GKE? I want the overall shape before the commands.**

Leaving the `v1alpha1` API takes six steps, done in this order:

1. Get GKE to serve both APIs, upgrading the cluster if needed.
2. Edit the sandbox values file of each environment.
3. Switch each environment by deleting warm pools, upgrading the sandbox chart, and restarting deployments.
4. Store every object as `v1beta1`.
5. Record `v1beta1` as the only stored version.
6. Update owner references.

Steps 4 and 5 cover the whole cluster, while steps 2, 3, and 6 repeat per environment. Once the sixth step is finished, check the migration.